**Q: Filling in an architecture doc for our app on Claude Models on Google Cloud (Anthropic managed). What do I write under "data-at-rest geo," and can we pick something else?**

Write `"us"`. The setting you're describing is workspace geo, which governs where data is stored at rest and where endpoint processing (image transcoding and code execution, for example) occurs. On Claude Models on Google Cloud (Anthropic managed), every workspace uses `"us"`, and the setting is not configurable. The Claude Console doesn't even show the **Workspace geo** field on this platform.

Document inference location on its own line, because it's an independent setting. Workspaces here allow all inference geos and default to `"global"`. For US-only inference, set `inference_geo: "us"` on each request to a Claude 4.6 or later model.